`precondition` is an optional nested attribute of the `anthropic_beta_bedrock_memory` resource in the Anthropic Terraform provider. It states a condition that the memory, a text document in a memory store, must meet for an update to apply. If the condition fails, the request fails with HTTP status 409. Omitting `precondition` makes the update unconditional.